Claude Mythos models get Resumable Messages on AWS only through the Bedrock offerings, and not in AWS GovCloud. The feature is a Messages API beta that resumes a paused turn with a resumption token. Amazon Bedrock lists Claude Mythos 5.1 and Claude Mythos 5. Amazon Bedrock (bedrock-runtime) lists Claude Mythos 5.2 and Claude Mythos 5.1, through InvokeModel only. No Mythos model appears in the list for Claude Platform on AWS.